A fenced `html`, `svg` or `json` block in an assistant turn's `content` normally gets a "> Render" toggle in the claude-api skill's full eval viewer. The toggle disappears once that turn carries attachments, which makes the structured field the single source for what is displayed. A runner evaluating a Claude app should therefore list an output a single time in `Turn.attachments`, skip any duplicate screenshot, and not count on the fenced text. The skill calls this rule "one slot per artifact."